# Release checklist for PHP code that streams from the Claude API

Go through these items before shipping code that streams with the Anthropic PHP SDK. Several of them concern `MessageAccumulator` (namespace `Anthropic\Lib\Streaming`), the class that turns stream events into a complete message.

- [ ] **Every environment has SDK v0.5.0 or later.** Calls such as `createStream(model: ..., maxTokens: ..., messages: ...)` pass arguments by name. Releases up to v0.4.0 expected one `$params` array, and they respond to named arguments by throwing `Unknown named parameter $model`.

- [ ] **Old installs have been upgraded.** The Composer package is named `anthropic-ai/sdk`, and `composer require "anthropic-ai/sdk"` performs the upgrade.

- [ ] **The accumulator factory matches the endpoint.** Use `MessageAccumulator::forMessages()` for `$client->messages` and `MessageAccumulator::forBetaMessages()` for `->beta->messages`.

- [ ] **Type checks match the endpoint too.** On `->beta->messages`, events and deltas are instances of the `Beta`-prefixed classes in `Anthropic\Beta\Messages`, so each `instanceof` test there should refer to that namespace.

- [ ] **No tool runs on unvalidated input.** The accumulator parses tool input, and input that fails to parse as JSON shows up empty in the message. A validation step has to stand between the message and the tool's execution.

- [ ] **Nothing depends on `parsedOutput()` after a stream.** On a message built by the accumulator, that method returns `null`.

- [ ] **Structured output is built explicitly.** For a `StructuredOutputModel` class such as `Person`, take the message's text block, here `$block`, and construct the object from its decoded JSON:

```php
$person = Person::fromArray(json_decode($block->text, true));
```